**Q: All Claude accounts treat data the same way, don't they? Why would the legal-clinic setup care which one we have?**

They don't, according to the `cold-start-interview` skill in Anthropic's `legal-clinic` plugin (GitHub repository anthropics/claude-for-legal). The skill states that Team, Enterprise, Work, Education and individual accounts have different guarantees about retention, use for training and subprocessor handling. It therefore has the clinic confirm which account tier it is on and what the applicable terms say about client data. This is the first of four ethical preconditions, to be confirmed with the supervising attorney and the school's IT or ethics office before any student uses the plugin on a real client matter. The answer gets documented in the plugin config.